A user who wants to ask questions about a GitHub repository needs a single point of contact that can reach both GitHub data and general tools. One of the Claude Agent SDK recipes in Anthropic's claude-cookbooks repository is laid out that way: user input goes to an agent, which branches to a GitHub MCP Server on one side and to its set of tools on the other. That design belongs to recipe 02, the Observability Agent.